**Saying "none" in the configuration tool**

Hana prepares the Claude Desktop configuration for a training lab. She wants a list setting to be present but to contain nothing, and she assumes she will have to write that part by hand.

Claude Desktop v2.2553.0 (2026-09-17) gave the Setup window for third-party (3P) deployments the ability to author an empty list for two keys: `allowedPluginMcpServers` and `allowedWorkspaceFolders`. Hana can produce either empty list from the Setup window.

For `allowedPluginMcpServers`, which names the plugin MCP (Model Context Protocol) server URLs that Cowork, Chat and Code sessions may connect, an empty list allows none. Servers from `managedMcpServers` and from organization plugins still connect. Because the key is then set, the app also stops starting plugin MCP servers on the device, except for organization plugins.